The Files API is an Anthropic API feature, announced in public beta on May 22, 2025, for storing and accessing documents when building with Claude. Developers upload a document once and reference it repeatedly across conversations, instead of managing file uploads in every request. Anthropic says this particularly helps applications that work with large document sets such as knowledge bases, technical documentation or datasets.